**Decision guide: who receives a StockPilot notification**

The notify-templates skill, written for the StockPilot inventory agent in Anthropic's cwc-workshops repository, gives Claude a routing table with four audiences. The questions below reproduce its conditions. PO stands for purchase order.

1. **Is there an active or imminent stockout on a top-100 SKU, or a supplier delay that causes a stockout within 7 days?** The message goes to the `ops` channel with `@here`. The table's example reads "0 on hand at WH-EAST, network out in <1d".
2. **Is a single PO above $25k, does the order deviate from the scored supplier, or is a new supplier under consideration?** The purchasing lead is notified by DM or email, not in the channel.
3. **Would one supplier's open-PO balance exceed $100k, or are duplicate POs suspected?** Finance is notified. These are the only two triggers, and nothing routine is sent there.
4. **Do none of these apply?** The plain `ops` channel is the default. It takes almost everything, including low-stock alerts, reorder recommendations, cycle-count adjustments and weekly reports.

Whenever Claude escalates beyond the default channel, the skill has it add one line saying which threshold was crossed.

For a case that needs human review, the skill also supplies an escalation template. It starts with an octagonal sign and the SKU, then gives the recommended quantity with a confidence value, comma-separated flags and a reason:

```
:octagonal_sign: *Review needed* — {{sku}}
Recommended qty: {{qty}} (confidence {{confidence}})
Flags: {{flags_csv}}
Reason: {{reason}}
```